Legal exposure was the reason a Lake Tahoe community group insisted on complete objectivity when researching the lake's decommissioned lead cables: any inaccuracy in its analysis could have invited legal challenges, according to its organizer. For producing research that was defensible and based on fact, he described Claude's capabilities as "transformative." The organizer was Evan Dreyer, speaking for the Tahoe Lead Removal Project in an Anthropic case study.